**Q: My prompt test suite for Claude has lots of cases, so I figured I'd send as many requests in parallel as possible. Any reason not to?**

Yes: API rate limits. When you set up a prompt evaluator, the tool that runs your prompt against test cases and scores the outputs, you need to keep those limits in mind. Claude Academy's course Claude with Google Cloud's Vertex AI recommends starting with low concurrency, meaning 1 to 3 requests running at the same time. Raise that number only if you don't encounter rate limiting errors. So begin within the 1 to 3 range, watch for those errors, and treat their absence as the condition for running more requests concurrently.